A deploy script at an escape-room company starts the containers, immediately searches their output once, and marks the release as broken when nothing matches. The containers connect Claude to the puzzle-reset checklist server.

An empty result that early isn't a verdict on a Claude Enterprise MCP tunnel. The search looks in the tunnel client's log for `relay authenticated`, the sign that Anthropic accepted the connect token. On Docker Compose, run it in the deployment directory:

```bash
docker compose logs tunnel-client | grep -E "relay authenticated|at capacity"
```

When no log lines come back in the first seconds, run the search again. The script should therefore repeat the search before it reports a failure. Only when a repeated search still finds no `relay authenticated` line does the troubleshooting case "The tunnel client never connects" apply. Helm installs follow the same rule with their `kubectl logs` search.